When a draft of investment banking material calls something "expensive", the professional wording is "premium valuation". At the low end, "cheap valuation" has two accepted substitutes, "attractive valuation" and "valuation discount". Both rules are entries in the IB Terminology Reference, which Anthropic's GitHub repository anthropics/financial-services keeps in the ib-check-deck skill of its pitch-agent plugin.